A contractor named Devon is wiring up the "Join" button on a Windows video app for a yoga studio. He has three text boxes on the window and wants to know what the button should do first, and what should happen if the Zoom library fails to start.

The WPF example in the SDK wrappers guide of the Zoom plugin (in `anthropics/knowledge-work-plugins`) starts by initializing `ZoomSDKManager`, the C++/CLI wrapper around the native Zoom SDK, with the path `.\sdk\x64\bin`. `Initialize` returns a boolean, and `JoinSession` is called only when that value is true. The token argument comes from the text box that holds a JWT token.

```csharp
private void JoinButton_Click(object sender, RoutedEventArgs e)
{
    bool initialized = _sdk.Initialize(@".\sdk\x64\bin");
    if (initialized)
    {
        _sdk.JoinSession(
            sessionName: SessionNameTextBox.Text,
            token: JwtTokenTextBox.Text,
            userName: UserNameTextBox.Text
        );
    }
}
```

If initialization returns false, Devon's handler skips the join entirely.